**Telling Anthropic's plugin catalogs from others**

To work out whether a Claude Code plugin marketplace (a catalog listing plugins) is one of Anthropic's, read its name. `claude-plugins-official` and `claude-code-plugins` are among the names that mark the official tier. A name like `claude-community` marks the community tier. Both sets of names belong to Anthropic, and Claude Code accepts them when the marketplace comes from a repository under `github.com/anthropics/`. A name outside both sets puts the marketplace in the remaining tier, third-party.